The Intuit QuickBooks plugin for Claude lets users move among companies without leaving the conversation they are in. Its Claude marketplace listing states this as "Switch between companies in one conversation." The plugin is meant for doing QuickBooks Online bookkeeping in Claude, including reconciling accounts, running reports and sending invoices.